The thinking `display` setting in the Claude API has no effect on what a response costs. Thinking, the work Claude does before answering, is billed in full under every `display` value. That includes `"omitted"`, which hides the thinking text. A request that switches to `"omitted"` shows less, yet the developer still pays for all of the thinking Claude did.